**Video to Text shows "Verified" on its Claude marketplace listing. Does that mean Anthropic checked who the developer is?**

That reading is correct. "Verified" is the developer tier shown for Video to Text, the video transcription plugin made by Pagespool, and the Claude marketplace explains the label in these words: "Verified plugins come from developers whose identity Anthropic has verified." The statement concerns the identity of the developer behind the plugin. Anthropic performed the identity verification, while the plugin itself is credited to Pagespool, which appears on the listing as its maker.